**Q: Did Anthropic alter any behavior in the httpx-aiohttp code that it ships inside its Python SDK, or is it only a copy?**

One piece of behavior was changed. In the vendored (copied-in) `transport.py` of the Anthropic SDK for Python, Anthropic PBC edited two entries of `AIOHTTP_EXC_MAP`, the table that maps aiohttp exceptions to httpx exceptions. The purpose is that a connection that fails without timing out is not reported as a timeout. The two entries now map `aiohttp.ClientConnectionError` to `httpx.ConnectError` and `aiohttp.ConnectionTimeoutError` to `httpx.ConnectTimeout`. Apart from those edits, Anthropic PBC added a provenance header to each vendored file in 2026; below that header, `__init__.py` and `client.py` match httpx-aiohttp 0.2.0 byte for byte.